**Configure**, **Apply** and **View** each report a different status for Enterprise Frontier Safeguards (EFS), a Claude Platform beta. **Configure** shows on the Programs page of the Claude Console when the organization has access. The other two appear on the **Enterprise Frontier Safeguards** card in the Verification Portal. **Apply** tells the company that it needs to apply, while **View** means an application already exists and the company waits for the decision. For a failed portal sign-in, or missing access that nothing explains, ask the Anthropic account team or contact support.